**The `prompt is too long` error**

`prompt is too long` is the message that the Claude Messages API returned when a prompt sent to Claude Sonnet 5.5 overflowed the context window. It arrives as a 400 error of type `invalid_request_error`. In the Claude Cookbook's extended thinking notebook, the Python request below produced `prompt is too long: 1800065 tokens > 1000000 maximum`.

```python
import anthropic

client = anthropic.Anthropic()

long_content = "Please analyze this text. " + "This is sample text. " * 300000
client.messages.create(
    model="claude-sonnet-5-5",
    max_tokens=20000,
    thinking={"type": "adaptive"},
    messages=[{"role": "user", "content": long_content}],
)
```